A two-person software company has no finance hire yet. One of the founders keeps the books in the evenings, already uses Claude for other work, and wonders whether there is an accounting add-on she could plug into it.

There is one called QuickStart. It is a plugin, an add-on that brings outside tools into Claude, listed in the Claude marketplace at claude.com/marketplace/plugins/quickstart. The listing describes it in three words: "AI-powered accounting".

To get it, she opens that marketplace page and uses the "Add to Claude" button, which opens in a new tab. The same page shows a short description of what QuickStart covers and the names of the tools it provides, so she can check them against her bookkeeping needs first.